`provider` is a string field on the `claude_chat_sync_source_created` activity in the Claude Compliance API feed (`GET /v1/compliance/activities`). That activity records a sync source being connected to sync external content into Claude chats, and `provider` names the external provider that backs the source. Example values are `github`, `google_drive`, `outline`, `slack`, `salesforce`, `google_calendar`, `gmail`, `asana` and `mcp_resources`. A partial activity for a GitHub source looks like this:

```json
{
  "type": "claude_chat_sync_source_created",
  "provider": "github"
}
```